`src/helpers/` in the Anthropic SDK for Rust follows the crate's general rule that a file's path is its module's path, with one exception. The stream types in `src/helpers/messages`, and their beta aliases in `src/helpers/streams.rs`, are public in the `streaming` module. Helpers for what is in beta sit under `helpers::beta`. A beta helper that has a stable twin takes the twin's name with `Beta`, as `BetaMessageStream` does. Code that several helpers share goes in `src/helpers/internal/`.